`build_metric` is the tool in the LogRocket plugin for Claude Code that queries LogRocket analytics data directly. It is one of six tools that the plugin provides. Among the example prompts in the plugin's marketplace listing, one asks for a metric: "Build a metric showing page load times for /dashboard over the past month".